**Q: After clicking Create connect token on our MCP tunnel's page, is there anything I should write down besides the token?**

Yes, the expiry date. In Claude Enterprise, the Owner clicks **Create connect token** under **Connect tokens**, enters a name, and picks a lifetime under **Expires in**. Copy the token immediately, as it's shown once, and record when it expires so that you can track it.

The name matters when a tunnel has several installs. For another install of an existing tunnel, don't create a new tunnel. Open the existing tunnel's page and name the new connect token for that install.

Handle the token carefully: any tunnel client that connects with it can receive any request for the tunnel.